Running `ant beta:sessions connect` attaches the `ant` CLI to a Claude Managed Agents (beta) session.

```
ant beta:sessions connect
```

The command serves two purposes. It can follow the session in your terminal, or it can open the session viewer, the same one that the Claude Console provides for inspecting what an agent did. That viewer is accessible only to Developers and Admins.